**Onboarding script sends an invite, then immediately adds the person to a Claude Enterprise group. The second step returns 404. Why?**

The person hasn't joined yet. `POST /v1/organizations/rbac_groups/{rbac_group_id}/members` takes a `user_id` and works only for someone who is already a member of one of your enterprise's organizations; anyone else produces a 404. Keep that call, made with a `write:rbac_groups` key, for existing members. For newcomers, list the groups in `rbac_group_ids` when you create the invite, and they are assigned when the person accepts. In Python:

```python
client = anthropic.Anthropic()

invite = client.organization.invites.create(
    email="newhire@example.com",
    role="managed",
    rbac_group_ids=["rbac_group_01UvWxYzAbCdEfGhIjKlMn"],
)
```

That invite needs both `write:members` and `write:rbac_groups`. Organizations whose identity provider provisions users automatically (JIT or SCIM) cannot create invites through the Admin API.